Drivers and passengers on a carpooling app leave ride feedback that gets screened once a day. The developer has Python code that checked one message per Claude API call and is converting it to handle a whole day's group. Two settings are open: which model keeps the job cheap, and how much output to allow.

Anthropic's batch moderation example, where several messages share one prompt, picks `claude-haiku-4-5-20251001` for lower costs and sets `max_tokens=2048`, an increased token limit to handle batches:

```python
response = client.messages.create(
    model="claude-haiku-4-5-20251001",
    max_tokens=2048,
    messages=[{"role": "user", "content": assessment_prompt}],
)
```

`assessment_prompt` contains the feedback messages, the unsafe categories and the JSON format. For comparison, Anthropic's single-message moderation example uses the same model with `max_tokens=200`. Longer responses might call for raising the limit further, within the model's maximum output.